The chief operating officer of a large manufacturer has budget to introduce an autonomous AI tool for office staff and wants a short playbook from someone who has begun that work.

When Anthropic asked Thomson Reuters CTO Joel Hron what he would tell another large enterprise rolling out Cowork, its product that gives Claude access to local files to complete tasks, he offered four lessons. First, start with a focused group of capable early adopters and let them pressure-test real workflows. Second, pick meaningful use cases, since trust builds when the system proves itself on consequential tasks. Third, treat governance as an enabler. Fourth, measure value beyond time savings. Hron was speaking from Thomson Reuters' own pilot, which began with a small group of employees who were already sophisticated Claude users.